Mei's colleagues all get a short confirmation at launch saying where their usage will be counted, and her terminal shows nothing. In an interactive Claude Code session, that startup line looks like this:

```text
This session names claude.ai Project 4b1d7e2a-9c3f-4e8a-b6d1-2f5a7c9e0b13 for usage reports (~/.claude/settings.json)
```

A missing line means either that the session can't send a Project or that nothing names one. Mei first checks her version, since the `attributionProject` setting needs v2.1.305 or later. Next come the requirements for sending: a claude.ai account sign-in, the Anthropic API used directly, not a cloud session, and `CLAUDE_CODE_ATTRIBUTION_HEADER` not set to `0`. Finally she confirms that some source holds a value that isn't empty, such as `CLAUDE_CODE_ATTRIBUTION_PROJECT`, `attributionProject` in a settings file, or the organization default.

These checks are for interactive sessions. The line never appears in `claude -p` or SDK runs.